A music school's timetable builder tells Claude to reason step by step and then strips that reasoning from the reply with string matching. The developer wants built-in reasoning, and perhaps titles to display during the wait.

Thinking, set with the `thinking` parameter on `/v1/messages`, provides reasoning in the Claude Messages API. Thinking and adaptive thinking are both fully eligible for zero data retention (Legacy ZDR and the beta EFS ZDR) and for HIPAA readiness. Under Legacy ZDR, that covers a Covered Model (one that otherwise requires 30-day retention) only if the organization qualifies to use it that way.

The titles are the exception. Thinking titles, requested with `display: "titles"`, are ZDR eligible only. If the organization is HIPAA-enabled, a request that sends the beta header `thinking-display-titles-2026-12-01` returns a 400 error, so such an organization uses thinking without titles.